**If I pip-install the Claude library, can I start sending requests right away, or is there signup involved?**

Installing the package isn't enough. A first call to the Claude API needs a Claude Console account, which you create at https://platform.claude.com/, plus one credential: either a sign-in through the `ant` command-line tool or an API key. The Anthropic Python SDK is the package named `anthropic`. The Claude Platform quickstart installs it inside a virtual environment:

```bash
python3 -m venv .venv && source .venv/bin/activate
pip install anthropic
```

After that, the SDK reads a key from `ANTHROPIC_API_KEY` automatically, or uses your `ant auth login` credentials when that variable isn't set.